The meta-ads-cross-platform-reporting skill builds a Meta performance scorecard that covers Facebook and Instagram. The listing for its plugin describes the scorecard as having stable metrics, breakouts, and freshness. It is one of twelve AI agent skills in Meta Ads Skills - Automations.app, which Automations.app made and which is listed in the Claude marketplace.